The beta header `managed-agents-2026-04-01` belongs to Claude Managed Agents, the Claude Platform feature in which an agent works inside a session. Managed Agents has beta status on both platforms that support it: the Claude API and Claude Platform on AWS. A developer who works with Managed Agents sessions on either platform is using a beta feature, and this header value is the one that identifies it.